**Silencing Remote Control phone alerts while your screen is unlocked**

Remote Control can send mobile push notifications when Claude Code shows a permission prompt or asks a question. To suppress them while you are at your unlocked computer, have an outside tool, for example a screen-lock listener, make a marker file on unlock and remove it on lock. Claude Code holds back those pushes for as long as the file is present, although server mode is excluded from this. On v2.1.181 or newer, point the environment variable `CLAUDE_CLIENT_PRESENCE_FILE` at the marker:

```bash
export CLAUDE_CLIENT_PRESENCE_FILE="/home/you/.present"
```